A script that Aisha wrote turns rows of a spreadsheet into skill entries for her university's bootstrap endpoint, which supplies admin-provisioned skills to the Claude for Microsoft 365 add-in behind an LLM gateway. Two entries fail, although no file server appears to be at fault.

The add-in sends one `Bootstrap skill failed to load` warning record to the OpenTelemetry collector for each failed skill, and its `reason` narrows the search. The value `spec has neither content nor url` means the entry's `content` and `url` are both missing or empty, so the add-in has nothing to load. Aisha should fill in one of them. The value `other_error` covers any failure without its own `reason`, such as `content` that isn't valid base64. In that case `exception.type` holds the error's name. The record doesn't name the skill, so she checks the generated entries herself.